**Q: Does the diligence meeting prep skill give me any numbers or reference points to bring, or only questions?**

It supplies reference points as well. The third step of dd-meeting-prep, a skill in the private-equity plugin of Anthropic's anthropics/financial-services repository, tells Claude to provide relevant benchmarks for each key topic. Four kinds are named. One is industry growth rates and margin profiles. Another is comparable company metrics, with the condition that a comps (comparable companies) analysis exists in the session. Claude also pulls out data points from the CIM (confidential information memorandum) or data room that warrant follow-up. The fourth kind is discrepancies between different data sources that need to be clarified.